To follow a modernization as it runs, a user can start Claude Code with `CLAUDE_CODE_ENABLE_FUNCTION_HOOKS=1 claude`, which turns on Claude Code's early-access function hooks. Those hooks are required by the live progress pane of Anthropic's Code Modernization plugin, itself in early access. Next to the transcript, the pane displays the code map, the progress of each part, the proof verdict for every built module and the next command to run, whatever the language and whichever of the three ways of building is in use. If the flag is left out, nothing is different.